**Questions from a team that already streams and caches**

*Our Claude API chat backend streams responses and uses prompt caching. Can we cross both off the list?*

Confirm them first. Caching code in the repository shows intent, while the logs show effect. If cache reads are above zero, caching is operating and the search for gains can move on. If they sit at zero, the optimization you counted as finished is still open.

*How do we learn what remains?*

The `/claude-api latency-optimize` subcommand accepts a plain question after its name:

```
/claude-api latency-optimize we already stream and cache, what's left?
```

A question gets an answer for your code and no edits. The reply lists the other changes that fit, one line each, with any paid option placed last and marked as costing more. The same subcommand also runs bare, or takes an idea to try, a target, a request for links only, or a budget for an unattended search.

*Is fast mode the obvious next step?*

It is one candidate, and it costs money. Task time is approximately calls × time to first token + output tokens ÷ output speed + everything else. Fast mode works on the middle term, and so does generating fewer output tokens, which adds no cost. Put the price of fast mode next to its measured gain, and consider shorter output alongside it. "Adds no cost" refers to dollars only, since shorter output can still change answers.

*What if neither shortens the wait?*

Then check where the seconds go. "Everything else" covers tool execution, the network, queues, rate-limit retries and your own processing. When most of the task's time is there, a lever aimed at output cannot reach it, and you need one that cuts time outside the model.